To see what an IT-helpdesk agent wrote down about the office printers, its developer has been starting a new conversation and asking the agent to quote its own note. She already has the note's `mem_...` ID in her logs.

With that ID, one call from her own code returns the text. On Claude Managed Agents, the note is a memory, a single text file inside a memory store that persists across sessions. In Python:

```python
mem = client.beta.memory_stores.memories.retrieve(memory_id, memory_store_id=store.id)
print(mem.content)
```

The memory ID goes first, and the store ID goes in the `memory_store_id` keyword. `retrieve` defaults to `view="full"`, so `mem.content` is included without an extra parameter. Memory stores are in public beta, and the SDK sets the `agent-memory-2026-07-22` header on this call automatically. Adding `managed-agents-2026-04-01` alongside it returns a 400.